**Forum answer: "My TypeScript worker quits and mentions the environment key"**

*Question.* I use Claude Managed Agents (beta) with one self-hosted sandbox per session. My agent needs custom tools, so I dropped `ant beta:worker run` for a TypeScript entrypoint. The container exits at once with an error that names the environment key. Should I pass the key in?

*Answer.* No. Your choice of entrypoint is correct: a sandbox that serves custom tools, or that uses non-default memory sync settings, constructs `EnvironmentWorker` and calls `handleItem()` (Python: `handle_item()`; Go: `HandleItem()`). The client needs no credential of its own, since the worker authenticates with the work item's secret, which Anthropic issues for the session.

A worker exits with that error, having run no tool calls, when it has no usable secret and no environment key. An outdated worker exits identically. Look at two things.

First, check the SDK version in the image. Running on the secret alone requires TypeScript SDK 0.125.0 or later. The equivalents are Python SDK 1.5.0, Go SDK 1.72.0, and `ant` CLI 1.32.0, or 1.33.0 of the CLI to use memory stores.

Second, check that the secret reaches the sandbox. `EnvironmentWorker` has two modes. With `run()` (Go: `Run()`), one process claims and runs sessions and passes the secret itself. With `handleItem()`, the item was claimed elsewhere, so you supply the secret. Either set `ANTHROPIC_WORK_SECRET` in the sandbox's environment or pass the `workSecret` argument (Python: `work_secret`; Go: `WorkSecret`). The method reads the same `ANTHROPIC_*` variables that a spawn script forwards, so compare your launcher's list with `ANTHROPIC_SESSION_ID`, `ANTHROPIC_WORK_ID`, `ANTHROPIC_ENVIRONMENT_ID`, `ANTHROPIC_WORK_SECRET`, and, if set on the host, `ANTHROPIC_BASE_URL`.